A data analyst's server returns templates that point to five spreadsheets by address, and the colleague writing the client app asks how it is supposed to tell what each one is for. The analyst was about to invent a naming scheme for the links. The Model Context Protocol (MCP), version 2026-07-28, already has a mechanism.

In an MCP prompt message, a pointer like this is a resource link: content of type `resource_link` that returns a URI for the client to fetch instead of embedding the contents. Resource links support the same Resource annotations as regular MCP resources, and those annotations help clients understand how to use them. Annotations on prompt content are optional metadata about audience, priority and modification times. The analyst can annotate each link just as she would annotate the resource itself, and her colleague has a single convention to read.